An equity research analyst who wants to create or update an investment thesis on a company can use a slash command from Anthropic's anthropics/financial-services repository on GitHub. The command takes a company ticker as its argument, signalled by the argument hint "[company ticker]", and carries the description "Create or update an investment thesis". Its name is `/thesis`, and it ships in the equity-research vertical plugin at `plugins/vertical-plugins/equity-research/commands/thesis.md`. The repository's README warns that nothing in it constitutes investment advice and that outputs are drafts for review by a qualified professional.